**Q: Financial Datasets plugin for Claude: which tools deal with who owns a stock?**

Seven of the tools on its Claude marketplace listing concern ownership. Two carry "beneficial" in their names: `get_beneficial_owners` and `get_beneficial_ownership`. Two are named for insiders: `get_insider_ownership` and `get_insider_trades`. Another pair is named for institutions: `get_institutional_holdings` and `get_institutional_investors`. The seventh is `get_index_fund`. These names line up with the listing's description of Financial Datasets, which includes "insider and institutional ownership" and "index fund holdings" among the data that the plugin offers for researching companies and markets.